**Prompt caching floor on `claude-haiku-5-5`: is it 1,024 tokens? That's the figure in my notes.**

Your notes are too high for this model. On Claude Haiku 5.5 the minimum cacheable prompt length is 512 tokens. A prompt of 512 tokens or more is long enough for prompt caching, and a shorter one is not.

Count tokens the way Claude Haiku 5.5 counts them. It uses the newer tokenizer shared with Claude 4.7 and later models, and the same text comes to approximately 30 percent more tokens than on Claude Haiku 4.5. A prompt that you measured at 450 tokens on Claude Haiku 4.5 would come to roughly 585 on Claude Haiku 5.5, which clears the 512-token threshold.